# How to trace changes to the Inference hooks connection

Inference hooks call an organization's endpoint to get verdicts on Claude requests. When that connection starts failing, the Compliance API shows what changed in its address, headers and signing secret.

1. **Fetch both activity types.** Keep paging until `has_more` is `false`.

   ```
   GET /v1/compliance/activities?activity_types[]=inference_hooks_config_updated&activity_types[]=inference_hooks_signing_secret_generated
   ```

2. **Look for a new secret.** An `inference_hooks_signing_secret_generated` activity (InferenceHooksSigningSecretGenerated) means that a request signing secret was generated for the configuration. With `rotated` false, it was the organization's first secret. With `rotated` true, it replaced an existing one, and the previous secret became invalid immediately.

3. **Look for a new address.** On `inference_hooks_config_updated`, read `webhook_url_changed`. It reports any change to the endpoint address, including the port, path or query, none of which `webhook_url` displays. Two kinds of record have it null or absent: the one written when the organization's Inference hooks setting was turned on (it sets `enabled` to false and changes no address), and activities recorded before the field was set on every save.

4. **Look for header changes.** A non-null `extra_header_names` gives the names of the custom HTTP headers attached to every Inference hooks request after that update. Null means that headers were not changed. The activity cannot show what a header contains, since values are write-only and never recorded.

5. **Check the circuit breaker.** Correcting the address or headers does not by itself clear a tripped breaker, which persists through configuration updates. It clears when an update explicitly requests it, recorded as `reset_circuit_breaker` being true, or whenever an update enables enforcement.